**Usage that doesn't count toward a cap can still be stopped by it**

Claude API usage that your app charges to customers with Linked billing (beta, part of Claude Platform OAuth) isn't added to the total measured against your usage tier's monthly spend cap. If your organization reaches that cap anyway, customers' requests fail along with everything else that the organization sends, even though the customers are the ones paying. The refusal to expect in that situation is `enforced_spend_limit_reached`.